Homeowners wait several minutes while a solar installer's assistant models their roof. Sometimes delivering the finished model returns 404 `thread_not_found`, and the app just apologizes and discards the work.

That result is recoverable. The app uses async tools on a Messages API message thread (beta), and the remedy is to replay the conversation from your own copy in a new create request that includes the result. In Python:

```python
reply = client.beta.messages.create(
    model="claude-opus-5-6", max_tokens=16000,
    system=SYSTEM, tools=TOOLS,
    messages=history + new_messages,  # new_messages holds the result
    thread={"type": "create"},
    betas=["message-threads-2026-08-12"],
)
```

One replay doesn't settle the matter. The new thread can expire too, and on some threads each request with a later result returns the error again. Keep the recovery path active for every result, and drop `thread` if most late results would fail.